Agent Skills come with a warning from Anthropic: the feature gives Claude access to execute code. Skills are folders that can include scripts alongside instructions and resources, and Claude loads them when they are relevant. Anthropic therefore tells users to be mindful about which skills they use and to stick to trusted sources to keep their data safe.